Once a week, a knitting guild's newsletter tool sends Claude a large pattern archive. Its author pictures the archive being saved like a file on a server disk, ready to be picked up cheaply the following week.

Prompt caching on the Claude API doesn't work like file storage. It keeps KV (key-value) cache representations of the cached content and cryptographic hashes of it. Both are held in memory only and are not stored at rest.

Entries are also short-lived. The minimum lifetime is 5 minutes for the standard cache or 1 hour for the extended one, refreshed when the content is used. After that, entries are deleted promptly, though not immediately, so the exact moment of removal isn't fixed.

The author should use `cache_control` for the cluster of requests within one newsletter session and plan on writing the archive to cache again each week.